A podcast transcription product summarizes episodes with Claude on Amazon Bedrock, running from three AWS accounts: development, staging, and production. The team wants each podcast network's requests tied to that network and asks what has to exist before the first tagged request.

User profiles provide the tie, since a profile's ID on a request attributes it to an end customer. For Amazon Bedrock, the profiles are created in an organization on the Claude API, with Claude Platform on AWS as the alternative. That organization's credentials only manage profiles, and calls to Claude still use the AWS side's credentials.

Linking comes first. Every AWS account that sends user profile IDs to Amazon Bedrock must be linked to the organization that creates the profiles. If all three accounts send IDs, the team links all three. Nobody on the team can undo a link alone, so the organization should be settled beforehand.